Four read-only values describe how an Anthropic telemetry destination is set up to receive traces. Two are Strings, `content_mode` and `endpoint_url`, one is a Boolean, `enabled`, and one is a Number, `max_content_bytes`. Between them they cover what spans contain, where the API posts them, whether the destination gets traces at all, and how much content a span can hold. The Anthropic Terraform provider groups the four under `items.traces` in its `anthropic_beta_telemetry_destinations` data source.